To let a turn in progress and its background tasks complete before a draining Claude Code self-hosted runner terminates a session's child process, give the drain a time allowance, and lengthen your host's stop timeout too. Draining begins at `SIGTERM`, except when `--defer-shutdown-max-min` postpones it. Within the allowance, a newly finished background task is treated as running until the turn that reads its result begins, limited by `SELF_HOSTED_RUNNER_BG_RESULT_GRACE_MS`. The allowance defaults to `0` and is set by `SELF_HOSTED_RUNNER_DRAIN_WAIT_MS` (milliseconds) or `--drain-wait-sec <n>` (seconds). This concerns self-hosted environments, a Team and Enterprise public beta.

```bash
claude self-hosted-runner --environment-secret-file <path> --drain-wait-sec 60
```